**Claude Code settings files also hold permissions**

The Claude Code settings files that define hooks are the same files in which granular permissions for Claude's actions can be set. This works at three levels: project (`.claude/settings.json`), user (`~/.claude/settings.json`) and local (`.claude/settings.local.json`). A developer can, for example, explicitly allow Claude to read all files in a directory so that approval is not needed every time, or block any modification of sensitive files.